**What does a progress checklist in an Agent Skill actually look like in Markdown?**

It has three parts in order: an instruction telling Claude to copy the list, a code block of unchecked items, and then a bold heading with instructions for every step. Claude copies the list into its response and checks items off. The opening of a research synthesis workflow shows the shape:

````markdown
## Research synthesis workflow

Copy this checklist and track your progress:

```
Research Progress:
- [ ] Step 1: Read all source documents
- [ ] Step 2: Identify key themes
- [ ] Step 3: Cross-reference claims
- [ ] Step 4: Create structured summary
- [ ] Step 5: Verify citations
```

**Step 1: Read all source documents**

Review each document in the `sources/` directory. Note the main arguments and supporting evidence.
````

Steps 2 through 5 each get their own bold heading and instructions in the same way.